A volunteer treasurer on a hunger-relief board faces a hard question before the annual budget vote: can the charity move more food without spending a larger share on running itself? One reported example comes from Montgomery County Food Bank in Texas. Anthropic's case study on the food bank's use of Claude says that lower operating costs let it deliver more food while holding overhead near 4%. The figure matters because 96% of donations there go directly to programs, which leaves little room for anything that isn't food. The clearest savings so far came from fleet and operations. Claude analyzed routing and shift patterns, the food bank staggered start times, and biweekly driver and warehouse associate overtime fell from 99 hours to 11. President and CEO Scott Burns credited that drop in large part to the analysis.